**Decision guide: replace, rotate, restore or isolate**

This guide follows the third project in Michael Moore's Anthropic article "Seven security projects for defenders to start now" (December 18, 2026): design infrastructure for resilience and flexibility. Moore assumes some attacks will succeed and aims to limit an intruder's reach and the time needed to recover. He holds that flexibility matters as much as hardening.

**If you don't know your recovery time,** pick one critical service and find out how long rebuilding it from scratch takes, using neither the production identity provider nor any credential an intruder could hold.

**If a host is suspect** and your infrastructure is defined in code and built from known-good images, you can replace the host instead of cleaning it. Capture the evidence needed for the investigation first.

**If credentials may be exposed,** short lifetimes and automated rotation let you rotate quickly. Signing keys, certificate authority (CA) roots and secrets held by third parties need separate plans.

**If recovery depends on backups,** note Mandiant's finding that ransomware operators actively target backup infrastructure, identity services and virtualization management planes. Moore recommends immutable backups in a separate administrative domain, credentials independent of the production directory, and scheduled tests of full restores.

**If you would need to contain damage in an emergency,** build and test the switches beforehand, such as cutting off a vendor's access, disabling a feature or running a service in a degraded mode.

**If a legacy system can't be rebuilt,** isolate it, monitor it closely and set a date for its replacement. Moore says migrations once too expensive to justify deserve another look, because models are increasingly efficient at reading old code, documenting it, writing the tests it lacks and ensuring a migration or rewrite passes them.